**Same prompt, more tokens after moving to Claude Haiku 5.5. Did the API format change?**

*I switched from Claude Haiku 4.5 to Claude Haiku 5.5 and my token counts jumped on identical text. Do I need to rewrite my response parser too?*

The higher counts come from the tokenizer, which is the component that splits text into tokens. Claude Haiku 5.5 shares its tokenizer with Claude 4.7 and later models, and that tokenizer turns a given input text into approximately 30 percent more tokens than Claude Haiku 4.5 does. Treat 30 percent as an approximation, because the exact increase varies with your content.

The tokenizer change is no reason to rewrite your parser. Requests, responses and streaming events on the Claude API keep their shape, and the difference shows up in whatever you measure or budget in tokens.